**Cut-off streams in the Claude Agent SDK: causes**

A cut-off stream is a stream of partial message events in the Claude Agent SDK that stops in the middle of a message. Its causes include an interrupted turn, a dropped connection, and a fallback to a non-streaming request. The cause affects what follows: `message_delta` arrives after an interrupt but can be absent after a dropped connection or a non-streaming fallback. From Claude Code v2.1.290, the cut message's `message_stop` event is delivered before the turn ends.